**Q: We're moving from Team to Enterprise next quarter. Some of us like talking to Claude Code by voice call. Does that carry over?**

It doesn't. Voice calls in Claude Code are available on the Pro, Max, Ultra, and Team plans, and Enterprise is the one subscription plan without them. On the four plans that have the feature, voice calls work in Desktop, on claude.ai/code, and in mobile cloud sessions.

Plan for the people who use voice calls today to lose them once they sign in under the Enterprise organization. Unlike features marked Admin-enabled or Owner-enabled, which are off until someone in the organization enables them, voice calls are listed as not available on Enterprise. This breakdown by plan covers claude.ai account sign-ins only.